Workers in self-hosted Claude Managed Agents on Docker Compose exit when the Docker daemon's socket is out of their reach, which can leave an agent's tool call unfinished. The workers' log, shown by `docker compose logs sandbox`, carries an exit message that names the setting to change. That setting is `CMA_DOCKER_SOCKET`. Give it the daemon's socket path in `.env`, and apply the change from the Compose terminal:

```bash
docker compose up -d
```